A communications manager at a hospital network hears from a friend at another company about Claude's beta tools for design work, slides and documents. She looks for them in her own Claude Enterprise account, finds nothing, and files a ticket asking IT to fix her access.

Her account isn't broken. The tools are Claude Design, Claude Slides and Claude Docs, all three in beta, and they are not available yet for HIPAA-ready Claude Enterprise organizations. A HIPAA-ready organization is one whose Primary Owner has activated HIPAA compliance under "Data and privacy" in the organization settings and accepted Anthropic's Business Associate Agreement (BAA). The BAA also excludes these three beta features from its coverage. Because her hospital network is HIPAA-ready, IT can answer that the features haven't yet been offered to organizations like theirs.